**Finding the script's output inside a hook**

Lin is writing a small check that should look at whatever Claude's scripts return and note which tools they used. She has the hook file open but doesn't know which field holds the output.

In Claude Code's Code Mode, an experimental feature in which Claude writes JavaScript that makes tool calls, the `REPL` tool runs the code. A `PostToolUse` hook that matches `REPL` reads the output from `tool_response`, which has fields such as these:

```json
{
  "code": "(await $`cat notes.txt`.text())",
  "result": "deploy token: abc123",
  "stdout": "",
  "stderr": "",
  "toolsUsed": ["Bash"]
}
```

Here `code` holds the JavaScript, and `toolsUsed` shows that it used `Bash`. Lin's check reads the returned text from `result`, `stdout`, and `stderr`. These are example fields and not a full list; `error`, for instance, is expected only when the code failed or was stopped.